Empty text blocks and sub-content blocks are two exceptions to the wide coverage of Claude prompt caching. An empty text block cannot be cached. A sub-content block, citations being the example, cannot be cached directly, so the top-level block is the one to cache. With citations, the cacheable top-level blocks are the document content blocks that serve as the material the citations reference, which lets caching and citations be used in the same Claude API request.